**How long do I hold an unused bucket and its access?**

You hold them for at least as long as the Claude Console lists the bucket as **Draining** under **Storage destinations**, the status it gets when the last workspace stops using it. To clear that status in Enterprise Frontier Safeguards (EFS, beta), you delete the bucket's storage destination. Organizations on Claude Platform on AWS don't get that exit: their Amazon S3 bucket remains **Draining**, and they should plan to retain it along with Anthropic's access to it.